**I'm new to this and don't know what I don't know. How do I get Claude to point out problems in my financial plan that I haven't thought of?**

Ask for exactly that. A follow-up prompt that works is: "What would a financial planner flag about this plan that I haven't asked about?"

Claude Opus 5.5 reasons across finance and tax and will surface issues you didn't raise. Examples include a narrow window for Roth conversions that a tax bracket transition creates, or an order of withdrawals that saves money over decades. It still works only from what you provided and doesn't see your circumstances the way a licensed advisor would, so review its findings with a fee-only financial planner or CPA before acting.